**Q: How does an admin take the Claude extension back out of Docs, Sheets, and Slides for the whole company? Does it vanish instantly?**

Removal of Claude for Google Workspace, the beta sidebar extension for Google Docs, Sheets, and Slides, happens in the Google Admin console. Go to Apps, then Google Workspace Marketplace apps, then Apps list. Select "Claude" and click "Uninstall app." The timing is tied to reloading: removal takes effect for all users the next time they reload a file. If you want the change to reach people who currently have a document, spreadsheet, or deck open, ask them to reload it after you uninstall.